The highest fabrication risk among model-knowledge citations lies in pinpoints such as subsection letters, volume and page numbers, paragraph numbers and regulatory subpart references, according to the privacy-legal plugin's reg-gap-analysis skill in Anthropic's claude-for-legal repository. Those always need checking against a primary source and are tagged `[verify-pinpoint]`. Citations that are real yet still call for verification, namely specific implementing regulations, agency guidance, case holdings, thresholds, effective dates and newly enacted state statutes, receive the tag `[verify]`.